The Claude Academy course "Claude with Google Cloud's Vertex AI" contains nine quizzes in total. Each of its eight topic modules closes with a quiz of its own, such as the "Quiz on prompt evaluation" or the "Quiz on tool use with Claude". The ninth is the final assessment quiz, which follows the last module. A completion badge is listed at the very end of the course outline.